Before picking a cloud for its new cluster, a wine-pairing app's team has one requirement: the agent may contact only a handful of named servers.

That requirement narrows the choice. With the `cma-sandboxes` Helm chart, which runs one Claude Managed Agents (beta) sandbox per session on Kubernetes, host allowlisting needs Google Kubernetes Engine (GKE) with Dataplane V2. Amazon EKS, other clusters, and GKE without Dataplane V2 have only the default mode, which allows the public IPv4 internet apart from blocked addresses.

On a qualifying cluster, set `egress.mode` to `fqdnGke` and fill `egress.fqdnGke.hosts`. Connections are then limited to port 443 on those hosts. Include every host that the agents' commands need, and keep `api.anthropic.com` listed unless sandboxes call the API through a proxy. List only hosts whose DNS you trust, and note that data can still leave inside DNS lookups.